Hannah, who manages finances for a travel agency, sees a button in its itinerary software reading "Link your Claude organization." The agency has no Claude Console organization yet, and she wonders what clicking involves.

The button starts linked billing, a beta feature through which Anthropic bills the agency directly for Claude usage in that software. After clicking, Hannah signs in to Claude and picks an organization if her email belongs to several. Without a Claude account or Console organization, she can create them there, add credits, and come back. She reads how billing works, then sets a monthly spend limit or continues without one; if the app is still in testing, a limit of $50 or less is required. An approval page says usage is billed under the organization's existing billing terms. Approving takes the Admin or Billing role and returns her to the app.